The estate software at Priya's firm holds a list of each client asset, how it is owned and who it pays on death. As the operations lead, she wonders whether that list counts as the client's wishes. The estate-and-tax-brief skill in Anthropic's Claude for Financial Advisors plugin says it doesn't: this balance sheet shows what is on file, not what the plan intends, so none of it goes on the intended side. When the skill calls its `titling-compare` subagent, the helper that compares accounts with the plan, it hands over two inputs. The plan structure from Step 2 is **intended**. The Step 4 account data, plus every balance-sheet value that stands in for the custodian, is **actual**. Each actual value is passed as the system returned it and is named with that system.